When three agents in the same Claude Managed Agents (beta) session were each created with the pre-built `xlsx` skill attached, that skill counts once. Counting covers all agents in the session and removes duplicates first. Attachment of skills, which are reusable filesystem-based expertise, happens during agent creation, and the resulting set is subject to a session limit of 500 skills.